**Added `output_config.format` to a working Claude Opus 4.5 call. Now it's a 400. Why?**

*Nothing else changed. The request still closes with the `assistant` message we've always used to start the reply.*

That closing `assistant` message is the conflict. It's a prefill: text placed last in `messages` for Claude to continue. On Claude 4.5 and earlier models a prefill is accepted, but not together with structured outputs, the feature that `output_config.format` sets. When one Messages API request has both, the Claude API returns a 400 error, and its `message` states the cause.

Structured outputs make the response follow your JSON schema, so remove the prefill and end `messages` with a `user` message. Plan for that change anyway: Claude Opus 4.5 is deprecated on Anthropic-operated platforms, and its recommended replacement doesn't accept a prefill.